**Q: I only care about skill usage inside Claude Code. What's the exact value to pass, and what are the other product options?**

Pass `claude_code` as a `product` filter on `GET /v1/organizations/analytics/skills`, the Claude API's beta Get Skill Usage endpoint:

```
GET /v1/organizations/analytics/skills?date=2026-03-02&filter[]=product:claude_code
```

There are five `product` values in all: `chat_cowork_unified`, `chat`, `claude_code`, `cowork` and `office_agent`. One of them is conditional. The value `chat_cowork_unified` is accepted only where Chat and Cowork unified is available. The endpoint is open to organizations on a Claude Enterprise plan, using an API key with the `read:analytics` scope.